Removing content from your site is the best way to make sure it won't appear in Claude outputs when Claude searches the web. The method applies to all content types. Anthropic gives site owners other options as well, including password protection, robots.txt rules for images and video, and disallowing Anthropic's bots, but taking the material off the site is the one it ranks as best.